Instructions written for the Claude Console are what a Google Cloud customer meets on the other Enterprise Frontier Safeguards (EFS) documentation pages. Someone running the EFS beta on Google Cloud's Agent Platform therefore needs another place to ask about four subjects: storage, keys, Transcripts and Safety Cases. The right contact for all four is the customer's Anthropic account team, which also handles access to EFS there.